**Same repository, fewer tools in a project thread**

Mei, a data engineer, noticed an inconsistency. When she started a Claude Code cloud session on her pipeline repository herself, the repo's MCP servers connected and its hooks ran. In a cloud thread inside a project, using the same repository, neither happened, and one of her custom commands was missing.

Nothing is broken in her repo. In Claude Code, a cloud thread in a project picks up less repository configuration than a normal cloud session does:

- It starts without the MCP servers defined in `.mcp.json`.
- It starts without the hooks and permission rules in `.claude/settings.json`.
- It can skip skills, agents and commands.

For work that depends on those servers or hooks, Mei uses a regular cloud session that starts with one repository and has none added later.